**Five mistaken assumptions about files in Claude Managed Agents (beta)**

**"The agent finds an upload at the `mount_path` I typed."** A file resource is an uploaded file attached to a session, and its `mount_path` is rooted under `/mnt/session/uploads/`. A prompt should therefore give the whole `/mnt/session/uploads/...` path. The agent's working directory defaults to `/workspace`, which is a different place.

**"The agent can edit my uploaded file directly."** Mounted uploads are read-only. When the agent changes such a file, it writes the new version to another path.

**"Any agent can hand back files."** Creating files in `/mnt/session/outputs/`, the directory whose contents the Files API captures, requires the `write` tool or the `bash` tool to be enabled. One of the two is enough.

**"File calls for Managed Agents must go through `client.beta.files`."** Upload and download work on `client.files` too. The call that lists a session's files by `scope_id` uses the `beta` namespace for a single reason: it has to pass the `managed-agents-2026-04-01` header, as in `client.beta.files.list({ scope_id: session.id, betas: ["managed-agents-2026-04-01"] })` in TypeScript.

**"Deliverables come back the same way from a self-hosted sandbox."** A self-hosted sandbox (`config: {type: "self_hosted"}`) runs tool execution in a container on the developer's own infrastructure. It has no `/mnt/session/outputs/`, and its worker does not upload deliverables. The developer picks an output directory under the working directory, states its full path in the agent's system prompt and collects the files from it.